Suppose the exact inputs to a Claude application cannot be known beforehand. A workflow, with its predefined series of Claude calls, depends on knowing them. The alternative is a design that generates inputs itself from what the user asked and requests further input whenever necessary. Those abilities belong to agents, the pattern in which Claude plans its own use of tools.